Tomasz runs operations for a channel team at a network hardware maker and keeps an internal list of every tool the team uses. A colleague has asked to add a Claude plugin for partner management, and Tomasz needs the exact names of what comes inside it.

The plugin is EULER for Partner Managers, and its Claude marketplace listing shows four included skills:

- `generate-qbr` generates a Quarterly Business Review (QBR) document for a specific partner.
- `partner-briefing` generates a pre-meeting briefing about a specific partner.
- `pending-approvals-triage` builds a prioritized, age-sorted worklist of everything awaiting a customer admin's approval.
- `portfolio-pulse` generates a one-screen pulse of a customer's entire partner portfolio.

For his entry, Tomasz can also note that the skills orchestrate the EULER MCP and are intended for partner-relationship managers at customer-admin scope.